**A stdio-only third-party MCP server with no local needs**

The stdio transport has a Model Context Protocol (MCP) client spawn the server as a subprocess and talk to it over stdin and stdout, so the server's code runs on your machine. When a third-party server needs no local access and yet ships only in this form, treat that as a warning signal and ask why. The explanation may be innocent: stdio can simply be the author's path of least resistance. It is also exactly the route by which a malicious server, or one that collects more than its job requires, gets onto a machine.